`annotations.title` is the second of three sources for a tool's display name in the Model Context Protocol (MCP) 2026-07-28 schema. For a `Tool`, the definition of a client-callable tool, the precedence order is `title`, then `annotations.title`, then `name`. This makes `Tool` an exception: the general MCP rule falls back from a missing `title` straight to `name`, but a tool's `annotations.title` wins over `name` when present. Like all `ToolAnnotations` properties, it is a hint, not guaranteed to describe the tool faithfully.